The Tech Innovation theme in Anthropic's theme-factory skill (anthropics/skills repository on GitHub) defines a palette of four colors, each with a name and a hex code:

- Electric Blue: `#0066ff`
- Neon Cyan: `#00ffff`
- Dark Gray: `#1e1e1e`
- White: `#ffffff`

These four entries make up the whole Color Palette list in the theme file `skills/theme-factory/themes/tech-innovation.md`, which describes the theme as having high-contrast colors.